The guideline-generation skill of Tribe AI's Brand Voice plugin for Claude Cowork specifies what Claude should summarize when presenting finished brand guidelines. The summary gives the total sections generated along with a confidence breakdown, names the strongest voice attribute and the most effective message, and states the number of open questions, if there are any.